Tomás is building an internal desktop tool and wants it to read files and run shell commands the way Claude Code does, without reimplementing those abilities. Claude Code can act as an MCP (Model Context Protocol) server that other applications connect to. One command starts it as a stdio server:

```bash
claude mcp serve
```

When he runs it, the terminal does not return to a prompt. That is expected: the command keeps running while it waits for a client to connect over stdin and stdout.

Before wiring it up, Tomás has to plan for approvals. The server only exposes Claude Code's tools to the MCP client. His own application is responsible for implementing user confirmation for individual tool calls, so any "allow this command?" step has to be built into his tool.